**`CLAUDE_CODE_DISABLE_EXPERIMENTAL_BETAS` in the desktop app's Code tab**

`CLAUDE_CODE_DISABLE_EXPERIMENTAL_BETAS` usually keeps Claude Code's MCP tool search off, but the Code tab of the desktop app is an exception. If you set the variable yourself and sign in to the app with a Claude account, tool search (the on-demand loading of MCP tool definitions) can stay on. Turning it off in the Code tab takes a second setting: `ENABLE_TOOL_SEARCH` must also be `false`.